Two similar strings come up when setting up AWS PrivateLink for Claude Platform on AWS. The one beginning `com.amazonaws.`, such as `com.amazonaws.us-east-2.aws-external-anthropic`, names the service when you create the interface VPC endpoint. The one that requests are sent to stays in the base URL unchanged for SDK clients and cURL, and resolves to the endpoint within the VPC provided private DNS is enabled on it. That second string is the service's private DNS name, `aws-external-anthropic.{region}.api.aws`.